Flows, lists and segments each have a plural and a singular tool in one Claude marketplace plugin. For flows the tools are `get_flows` and `get_flow`, for lists they are `get_lists` and `get_list`, and for segments they are `get_segments` and `get_segment`. The plugin that offers these three pairs is Klaviyo, whose tagline is "Report, strategize & create with real-time Klaviyo data".